# Recipe: a console viewer for advisor guidance

While tuning prompts, you may want to print what the advisor model told the executor model. This recipe applies to the advisor tool of the Claude Messages API, which is in beta (header `advisor-tool-2026-03-01`).

**Pick an advisor that you can read.** Claude Opus 4.8, Claude Opus 4.7, Claude Opus 4.6, Claude Sonnet 5 and Claude Sonnet 4.6 return `advisor_result`, with plaintext in `text`. Any other advisor returns `advisor_redacted_result`, with ciphertext in `encrypted_content`.

**Confirm the pairing.** The plaintext advisor must be one that your executor accepts. For some executors the recipe cannot work, as they accept encrypted-advice advisors only. A `claude-sonnet-5` executor with `claude-opus-4-8` as advisor gives readable advice.

**Set `max_tokens` on the tool if the viewer should flag truncation.** Only then do results include `stop_reason`.

This Python function takes content blocks as plain dictionaries:

```python
def show_advice(blocks):
    for block in blocks:
        if block["type"] != "advisor_tool_result":
            continue
        result = block["content"]
        if result["type"] == "advisor_result":
            print(result["text"])
        elif result["type"] == "advisor_redacted_result":
            print("[encrypted advice]")
        if result.get("stop_reason") == "max_tokens":
            print("[advisor reached its cap]")
```

With `claude-opus-4-8`, the first branch handles blocks of this shape:

```json
{"type": "advisor_tool_result", "tool_use_id": "srvtoolu_abc123",
 "content": {"type": "advisor_result", "text": "..."}}
```

The `stop_reason` value describes the advisor's sub-call and is drawn from the values of the top-level Messages API field of the same name. Expect `"end_turn"` typically, and `"max_tokens"` when the cap was reached.

The function only reads. The blocks themselves must go back to the API unaltered in later requests.